**Q: I assumed ZoomVideoSDKBot can't join a password-protected session because it only takes three arguments. Do I need to edit the code?**

No edit is needed. The `ZoomVideoSDKBot` in the Video SDK Linux session-join example of the partner-built Zoom plugin, in Anthropic's knowledge-work-plugins repository, accepts an optional session password as a fourth argument. It comes after the session name, the user name and the JWT token:

```bash
./ZoomVideoSDKBot "test-session" "Bot" "$JWT_TOKEN" "password123"
```

The first three arguments are required. When the fourth is left off, the example's `main.cpp` uses an empty password:

```cpp
const char* sessionPassword = (argc >= 5) ? argv[4] : "";
```